**The `cost` object in Usage and Cost Analytics API rows**

The `cost` object appears on every row returned by `GET /v1/organizations/analytics/cost`, an endpoint of Claude Platform's beta Usage and Cost Analytics API. It has four fields:

- `amount`: the cost with discounts applied, before any credits.
- `list_amount`: the cost calculated at list prices.
- `currency`: `"USD"` in every case.
- `requests`: the request count.

Credits have not been subtracted from `amount`.